**My provisioning script runs `claude plugin install --json`. How can it tell that a plugin's install command failed, as opposed to only printing something to stderr?**

Read two fields that Claude Code 2.1.330 (November 20, 2026) added to the results of `claude plugin install --json`:

- `commandPrinted` is true when the plugin's install command wrote to stderr.
- `commandFailed` covers the cases where the install command exited with an error, was killed or timed out.

They report different things. `commandPrinted` tells you there was stderr output, whereas `commandFailed` tells you how the command ended. To detect failures, have the script check `commandFailed`, and use `commandPrinted` to learn whether the install command wrote anything to stderr.